Create External Key is the Claude API method at `POST /v1/organizations/external_keys`. Calling it produces a CMEK external key config, a record of a KMS key that belongs to the caller's organization. The body must contain `provider_config`, and it may also carry `display_name`, `geo` and `user_profile_id`. The `anthropic-version` header is optional.

```bash
curl https://api.anthropic.com/v1/organizations/external_keys \
    -H 'Content-Type: application/json' \
    -H 'anthropic-version: 2026-10-21' \
    -H "Authorization: Bearer $ANTHROPIC_API_KEY" \
    -d '{
          "provider_config": {
            "kms_arn": "arn:aws:kms:us-east-1:111122223333:key/abcd1234-5678-90ab-cdef-000011112222",
            "type": "aws"
          },
          "user_profile_id": "uprof_01SDCCSbTxrXDpWc1phhtcfK"
        }'
```